Anyone contributing code to the anthropics/claude-agent-sdk-python repository (the Claude Agent SDK for Python) can have lint checks run on their own machine before each push, in line with what the CI workflow checks. This behavior comes from a git pre-push hook, and the way to get that hook installed is to run the project's initial setup script:

```bash
./scripts/initial-setup.sh
```